After a toy company retires a product line, its IP specialist wants the old name's trademark to stop producing renewal reminders, while keeping a record of when the company let it go. In the ip-legal plugin from Anthropic's claude-for-legal repository, the portfolio skill handles this as a status change in its update mode:

```
/ip-legal:portfolio --update
```

She gives an instruction such as "Mark TM-US-004 as abandoned." The skill then tells Claude to do three things in the register, which is the `portfolio.yaml` file of tracked assets. It updates the asset's `status`, it clears `next_deadlines`, the asset's computed upcoming deadlines, and it notes the date abandoned. Marking the status also matters for the skill's audit mode, which flags `lapsed` assets that are not marked `abandoned` or `cancelled`.